A video or chat interface that fails to open in an app built on the Zoom Contact Center Android SDK points to an identifier mix-up, according to the Zoom plugin, a partner-built Claude plugin, in its Contact Center Android troubleshooting guide. Chat, video and ZVA take an `entryId`, whereas scheduled callback and campaign take an `apiKey`. The place to look for the mistake is `ZoomCCItem`, since the guide's stated cause is the wrong identifier type in it.